reviewer is a component of the Timebase Atlas plugin on the Claude marketplace that checks a Timebase Atlas domain or library and reports findings without changing anything. The listing gives it three uses. One comes before a change, asking whether a plan conflicts with or duplicates what already exists, and another comes after a change.